**Which Claude Code release brought in the environment variables for bash timeouts? Also, an old tutorial walks through an MCP setup wizard, and I'm unsure whether to follow it.**

Claude Code 0.2.108, released on May 13, 2025, answers both. It introduced two environment variables for bash timeouts, `BASH_DEFAULT_TIMEOUT_MS` and `BASH_MAX_TIMEOUT_MS`.

The same version deprecated the wizard interface for MCP (Model Context Protocol) in favor of other MCP commands. That wizard had arrived in version 0.2.32 (April 2, 2025) as a step-by-step interface started with `claude mcp add`. A tutorial built around the wizard therefore describes something deprecated as of 0.2.108, and the other MCP commands are the route that release pointed to.